**I renamed the `ant__` tool on my top-level agent, so I figured session creation was fixed. Still 400. What did I miss?**

Cleaning the session's own agent may not be enough. Claude Managed Agents (beta) also refuses a new session with a 400 error when a custom tool whose name starts with `ant__` sits on an agent listed in `predefined_agents`, either under `subagents` or under `workflows`. Go through the agents in both lists and rename or remove any such tool.

The field names differ by SDK language. Java and PHP call the list `predefinedAgents`. C# and Go call it `PredefinedAgents`, and they capitalize the parents as `Subagents` and `Workflows`. Sessions that already exist keep going unaffected, since the refusal applies to new sessions.